The head of procurement at a regional retailer has been asked to approve a new AI supplier. His purchasing and billing already run through the company's cloud account with Amazon, and he would rather extend that arrangement than set up a separate one.

Claude on AWS, as Anthropic describes it, fits that preference. It pairs Anthropic's frontier models, which are focused on safety, with the customer's own AWS account, billing, and procurement controls. Anthropic names three uses: giving a team a thinking partner, building agents, and shipping AI products to customers, all within the AWS environment. For production, Anthropic points to AWS scale and uptime, built for enterprise workloads. The retailer would start from one of three offerings: Claude Platform on AWS, Claude on Amazon Bedrock, or Claude Enterprise in AWS Marketplace.